`enable_analysis` is the merchant agent setting in Anthropic's `commerce-agents` repository that turns on the analysis delegate. With it set, the module `analysis.py` in `merchant_agent_runtime`, the Messages API turn loop package, builds the `run_analysis` delegate. Two limits apply to that delegate. A single run stops at `analysis_timeout_s`, and the executor that carries out tool calls allows `max_delegate_calls_per_turn` runs in one turn.